Some Claude Code settings keys work only when they arrive by one of three specific paths. You can pass them with the `--settings` flag, provide them in the `settings` option of the Agent SDK, or apply them by calling the SDK's `applyFlagSettings()` method. Claude Code labels keys with this restriction as `Host only`, a scope distinct from `User`, `Project`, `Local`, `Managed`, `Any file` and `Global config`.